MCP tunnel routes in Claude Enterprise operate on an internal host and port. Adding one exposes each path served on that host and port, including paths that have nothing to do with the Model Context Protocol (MCP) endpoint, so require authentication path by path. Three kinds of endpoint may remain open without authentication on the route's port: OAuth metadata, OAuth token and OAuth registration endpoints. Nothing else qualifies for that exception.